**Q: I'm testing a Claude apps gateway on my own machine over plain HTTP, and Claude Code asks me to approve the delivered settings after every sign-in. Shouldn't it remember?**

For that setup it won't. Claude Code saves no approval for a loopback development gateway reached over plain HTTP, so the security approval dialog comes back after each sign-in. For other Claude apps gateway sign-ins, Claude Code keeps one approval per gateway in your configuration directory. It then shows the dialog again in three cases: the settings that require approval have changed, you sign in to a different gateway, or you accept a new certificate for the same gateway.